**Interactive connectors in Claude and the MCP Apps extension**

On January 26, 2026, Anthropic announced interactive connectors for Claude. An interactive connector is a work tool that a user can open and operate inside a Claude conversation. Asana, Slack and Figma were the headline examples, and each can be used without switching to another tab.

The change built on an ability Claude already had. Claude could connect to a person's tools and take actions on that person's behalf before this release. What interactive connectors added is visibility: the tool now appears in the conversation itself, so the user can see what is happening and collaborate in real time.

The technology underneath is called MCP Apps. It is an extension to the Model Context Protocol (MCP), the open standard for connecting tools to AI applications. With MCP Apps, any MCP server can deliver an interactive connector with a rich user interface, and it can do so within any AI product that supports the extension. Claude is one such product, but the extension is not limited to it. The extension had its own announcement, titled "MCP Apps - The First Official MCP Extension."

Anthropic described the work as a second step. In its words, "We open sourced MCP to give the ecosystem a universal way to connect tools to AI." The company said it was now extending MCP further so that developers can build interactive UI on top of the protocol, wherever their users are.